**Sandbox permission prompts in fullscreen mode**

A sandbox permission prompt asks you to choose whether Claude Code's sandbox should allow something. In fullscreen mode, these prompts gained mouse support with Claude Code 2.1.354, released December 21, 2026: you could click a choice to answer. Clicking was added alongside the keyboard, so pressing a choice's keys remained a way to respond.